**Can I check a spend limit increase request from the terminal?**

*Q: New to all this. I'd like to see a spend limit increase request in the Claude API without writing a program first. What would I type, and how do I prove who I am?*

A single curl command does it. The Claude API's Get Spend Limit Increase Request endpoint can be called like this:

```bash
curl https://api.anthropic.com/v1/organizations/spend_limit_increase_requests/$SPEND_LIMIT_INCREASE_REQUEST_ID \
    -H 'anthropic-version: 2026-10-21' \
    -H "Authorization: Bearer $ANTHROPIC_API_KEY"
```

Two shell variables need values beforehand. `SPEND_LIMIT_INCREASE_REQUEST_ID` holds the ID of the request you want to see, and `ANTHROPIC_API_KEY` holds your key. Authentication happens in the `Authorization` header, where the key is sent as a Bearer token: the word `Bearer`, a space, and then the key. The `anthropic-version` header is optional for this call.